After uploading notes from a first conversation with the accused manager, an attorney at a bank knows she will need a second session. She does not want her list of sources to show that interview as finished. The internal-investigation skill in Anthropic's claude-for-legal repository, within the employment-legal plugin, leaves that call to her.

Each matter has a sources checklist, stored as `sources-checklist.yaml`, listing items such as "Respondent interview." When newly added data corresponds to one of those items, the skill tells Claude to ask the attorney whether it should be marked complete or in-progress. Claude is instructed not to mark it complete automatically, because the attorney decides when a source is adequately covered. In this case she answers in-progress, and can choose complete once the follow-up notes have been added.